Before his training department adds a video analysis tool to Claude, an operations manager wants to know who is behind it and whether anyone has confirmed that the maker is who it claims to be.

The Cloudglue listing in the Claude marketplace answers both questions. It names the maker as Aviary Inc., and it shows the developer tier "Verified". The marketplace explains the label this way: "Verified plugins come from developers whose identity Anthropic has verified." So for Cloudglue, the tier tells the manager that Anthropic has verified the identity of its developer.

He can check this himself on the plugin's page at claude.com/marketplace/plugins/cloudglue, where the developer tier and the "Made by Aviary Inc." line appear near the "Add to Claude" button, together with a "Learn more" link about the tier.